**I'm new to this. I chose "don't ask again" yesterday, and today Claude Code asked me about the very same command. Doesn't that option always save?**

It doesn't always, as of Claude Code 2.1.323. Choosing "don't ask again" creates an allow rule, and in two situations that rule now lasts only for the current session and isn't saved. One is when the rule looks like it holds a secret. The other is when it would be saved to a `settings.local.json` file that git tracks. Check whether your command contained something resembling a secret, or whether git tracks your `settings.local.json`; either one would explain the repeat prompt in a new session.